**Five assumptions that break on Claude Admin API sensitive actions**

A *sensitive action* is an Admin API request in a Claude Console organization that needs an access token by default, nearly always with the `org:admin` scope. These beliefs lead to failed requests. Paths follow `/v1/organizations`.

**"A workspace update is a workspace update."** The body matters. `POST /workspaces` and `POST /workspaces/{workspace_id}` are sensitive with `external_key_id`, which sets the external key, or with `inference_data_privacy`, which sets External Storage or human review. Likewise, `POST /workspaces/{workspace_id}/archive` is sensitive when the workspace has External Storage attached.

**"Testing a destination is exempt."** `POST /telemetry_destinations/{destination_id}/test` is on the list, along with adding, changing and deleting an OpenTelemetry destination and adding or removing its workspaces at `/telemetry_destinations/{destination_id}/workspaces/{workspace_id}`.

**"Only turning a protection off is sensitive."** `POST /compliance_settings` is sensitive whether it turns the Compliance API on or off. Replacing the IP allowlist with `POST /ip_allowlist` is sensitive too.

**"The API key exception lets any key manage admins."** Until an admin enables that exception, no API key can invite an admin, grant the role, or change or remove an admin. Afterward, a personal key or service account key still needs its linked account to be an admin. The exception also has a cost: someone who finds a leaked key can perform sensitive actions.

**"Every rejection names its cause."** A request about an admin can return a 400 with no `error.details.error_code`. Verify that the credential, and the address that it came from, meet the conditions for managing admins. If nothing is wrong there, the organization might not support this through the API, so try the Claude Console.